**What does a sensible dry run look like before upgrading the model behind our support agent on Claude Managed Agents?**

Start with the prompts. Read the new model's prompting guide and draft changes to the agent's system prompt, its skills, and the messages that your application sends.

Next, make a copy of the agent in Claude Managed Agents (beta). Give the copy the new model, your draft prompts, the model settings you picked (such as `effort`), and the advisor you chose. An advisor is a second model that the agent consults. Run your typical tasks, say a set of representative support tickets, on the original agent and on the copy. Compare the two on results, cost, and latency, and finish all of this before updating the original.